Somewhere in a forty-turn session, a construction-estimating assistant on Claude Opus 5.5 loses its earlier reasoning, and the developer wants logs that name the request where it happened. The Claude API's preserved-thinking check binds each thinking block to the `system` prompt, the `tools` and the messages before it, so the logs should follow those three parts.

Keep these for every request:

- each entry of `input_transformations`, the top-level response array that reports dropped blocks
- the `anthropic-thinking-prefix-mismatch` response header, when it is present
- a hash of the canonical `system`, a hash of the `tools` keyed by name, and a hash of `messages` up to each replayed thinking block, all computed client-side

The hashes matter because the header is unpublished, may change or stop without notice, and can be missed on streamed responses. With no header at all, the request where a digest changed still stands out.